**Q: So when I open up the result for one request in a Claude API batch, what will I actually find inside? I'm curious what shows up when things don't go well.**

It depends on how processing went. In the beta Message Batches API, the processing result for a request is a `BetaMessageBatchResult`. If processing was successful, it contains a Message output. If processing failed, it contains an error response. If processing was not attempted, it contains the reason why, such as cancellation or expiration.

The last two cases are different situations. An error response means that processing failed, while a reason such as cancellation or expiration means that processing of the request was not attempted.